Searching, updating and managing a wealth management firm's CRM data from inside Claude is the job of a connector offered in the Claude marketplace. The CRM in question was built for financial advisors and wealth management firms, and the connector brings its data directly into Claude. Both the customer relationship management product and the marketplace listing go by the name Wealthbox.